Comparing legal software for his partners, a law firm's operations manager has seen products in which AI is a single add-on, and he wants to know whether a given vendor goes further than that. For Legora, a legal technology company serving law firms and in-house teams, Anthropic's customer story describes broad use. Legora uses Claude throughout its platform, where it powers three kinds of work: assistant tools, document review and intelligent workflows. The story also says that with Claude, Legora offers flexible agentic workflows across its entire legal platform, and that these workflows adapt to different practice areas and case types. The manager can therefore tell the partners that, by Anthropic's account, Claude is integrated throughout Legora's legal technology stack and is not confined to one feature.